**The Plugin recommendation dialog in Claude Code**

**Plugin recommendation** is the dialog Claude Code shows when a CLI's `<claude-code-hint />` tag passes the prompt checks. It lists the plugin, its marketplace and its description, and names the first word of the shell command Claude ran so users can spot a mismatch:

```text
The example-cli command suggests installing a plugin.

Plugin: example-cli
Marketplace: claude-plugins-official
Description: Official integration for example-cli deployments
```